**Q: We require the sandbox through managed settings, and Claude's iOS Simulator tools are now off for our developers. Which exact configuration triggers that?**

On Claude Desktop v5.1231.0 or later, the tools are off when both `sandbox.enabled: true` and `sandbox.allowUnsandboxedCommands: false` are set in either of these places:

* **On claude.ai**: server-managed settings that the desktop app has fetched
* **On the Mac**: the `com.anthropic.claudecode` MDM profile, or the managed settings file when no such profile sets a policy key

In a settings file, the pair looks like this:

```json
{
  "sandbox": {
    "enabled": true,
    "allowUnsandboxedCommands": false
  }
}
```

Developers can still tap in the iOS Simulator pane themselves. The pane is in public beta in Claude Code Desktop on macOS.